**Claude Code at Syracuse: developers only, right?**

No. Anthropic's case study on Syracuse University says Claude Code saw immediate uptake from both developers and non-developers upon release. One classroom development specialist with no Python experience used it to prototype control system software. Andrew Joncas, the university's Assistant Vice President of Enterprise Data and AI, recalled how quickly that happened: "I went by the conference room, and the monitor outside said 'Claude Code session on writing Extron control system software.'" He added, "It had been one week." The case study lists adoption of Claude Code by non-technical staff within one week of the pilot launch among the university's results.